Seeing `is not available for this session` on a new create request doesn't mean that sessions created earlier have lost anything. One cause of that 400 in Claude Managed Agents (beta, header `managed-agents-2026-04-01`) is that Anthropic has stopped offering async tools. When the offer ends for new sessions, a session that was already created with async tools retains its async tools.